On a personal laptop with admin rights, saved passwords and open internet access, a developer tries out a recipe clipping assistant that lets Claude drive the screen. The setup was quick, but it exposes nearly everything on the machine.

Claude Platform's computer use tool carries unique risks, distinct from those of standard API features, and they are heightened when Claude interacts with the internet. Three recommended precautions change this setup:

1. Run the desktop in a dedicated virtual machine or container with minimal privileges, to prevent direct system attacks or accidents.
2. Keep sensitive data, such as account login information, away from the model, to prevent information theft.
3. Limit internet access to an allowlist of domains, here the few recipe sites, to reduce exposure to malicious content.

All three are in the developer's hands, since the application runs every computer use call in an environment the developer controls.